**Q: Surely the messages I leave byte-for-byte identical after a client-side summary keep their thinking? I only replace the older half of the history. Claude Opus 5.5, Claude API.**

They don't. Under preserved thinking, each `thinking` block's `signature` records the system prompt, the tools and every message before the block, and the API requires a match when you replay it. Your untouched turns were produced with the full history present, so they fail once a summary stands where that history was. Running the summarizer off the critical path changes nothing: when the summary is swapped in later, every turn produced above the swap point fails the same way. Neither keep-tail nor background compaction has an append-only client-side form unless you use the `compact-2026-09-04` beta.